**I'm used to putting scope, redirect URI, and state in the authorize URL's query string. Same for Claude Linked billing?**

No. A Linked billing approval (beta, Claude Platform OAuth) begins with a pushed authorization request: a POST from your back end to `https://auth.claude.com/v1/oauth/par`. It passes the approval's details from your back end instead of through the browser. Those details include the scope, your registered redirect URI, the `state`, the PKCE code challenge, the customer's user profile ID, your client ID, and a client assertion.

The response contains a `request_uri`. The URL that the browser then visits, `https://auth.claude.com/oauth/authorize`, carries your `client_id` and that `request_uri`. Since a `request_uri` works once and expires after 10 minutes, repeat the POST for every click on your link button.